Claude Sonnet 4 scored 18% higher on a large legal evaluation set that is proprietary to Legora, the legal technology company, according to Anthropic's Legora customer story. The result covers big, complex tasks. Two areas supplied the largest share of the gain: staying consistent over large tasks and documents, and accurately following complex instructions.